Keeping Claude Tag out of a single-workspace channel can take two extra controls when the app is installed across a whole Slack Enterprise Grid: running `/remove @Claude`, which a member can undo by re-adding Claude, and switching off **Enable Claude Tag in this channel** on the channel page's **General** tab, a switch missing when the **Slack** page shows **Respond in channels**. Use both unless you can confirm three things: `enterprise_` code pairing for the Grid, no other Claude organization paired to any Grid workspace, and the pattern placed on the **Slack** page. Only then is a blocked channel pattern enough alone.